**Four counts in the TRES Finance rollup workflow, compared**

The `tres-rollup-rules` skill in the TRES Finance plugin for Claude Code uses several counts while proposing rollup rules, which consolidate repetitive sub-transactions into one entry per interval. Each count answers a different question.

| Count | Question it answers |
|---|---|
| Group size | Should the interval be daily or monthly? |
| Rollups produced | What has an existing rule actually done? |
| Validated preview counts | What would a candidate rule match? |
| Reported volume | What does the user see in the HTML report? |

Group size decides the interval: more than about 500 sub-transactions means DAY, and anything else means MONTH.

Rollups produced looks backward at a rule that already exists. The count comes from this query:

```graphql
subTransaction(type_In: ["rollup","rollup_fee"], typeId: "<rule_id>")
```

The skill regards a rule as ineffective only when it has produced about nothing and also matches about nothing at present.

Validated counts look at candidates. In the Step 2.5 gate, each candidate is checked separately with Check 1 of the `tres-rollup-review` skill (one `subTransactionRollupRulePreview` call), followed by Check 2 and Check 3. Its PASS, DROP or FIX verdict is recorded with exact sub-transaction and parent-transaction counts, so ten candidates take ten preview calls.

Reported volume shows those same validated figures in the column titled `Volume (sub-tx / tx)`, always with a `~` in front, as in `~1,240 / ~310`. The prefix is there because the ledger filters behind the "Preview matched txs" link cannot express every rule filter exactly.